**Q: The name of my Agent Skill, `bigquery-skill`, already explains itself. I assumed I could leave the description blank. True?**

No. `description` is a required field in the YAML frontmatter of `SKILL.md`, and an empty value violates the validation rules. So does a value over 1,024 characters, or one containing XML tags.

Passing validation is only the minimum. A good description is specific, includes key terms, and covers two things: what the Skill does and when to use it. For example:

```yaml
name: bigquery-skill
description: Answers questions about revenue metrics, sales pipeline data and product usage analytics in BigQuery. Use when the user asks about revenue, pipeline or usage.
```

At startup only the name and description of each Skill are pre-loaded, and Claude reads `SKILL.md` itself once the Skill becomes relevant.